Halfway through a maintenance window, the operator of a legal-drafting product has stopped the sandbox manager, put a new proxy in place, and read a session through it with a `200` response. She is upgrading self-hosted Claude Managed Agents from 0.16.0 on Kubernetes and now needs everything running again.

The sandbox manager is called the dispatcher. She adds any dispatcher settings to the sandbox values files of both releases, old and new. She applies them with the running release's chart and resolves any `.spec.replicas` conflict. Once the settings have applied, she starts each environment's dispatcher:

```bash
kubectl -n cma scale deployment cma-dispatcher --replicas=1
```

Only the namespace changes from one environment to the next. Finally, she starts her own workers and her clients again. The same sequence holds for any upgrade from 0.16.0 or earlier that changes the dispatcher's proxy or address.